A company's chief operating officer is tired of taking notes during board calls. He asks the legal team whether their AI drafting tool can sit in on Thursday's video conference and write down the debate as it happens.

The board-minutes skill in Anthropic's corporate-legal plugin does not do that. Its stated limit reads: "It does not attend the meeting or capture real-time discussion — it drafts from materials and attorney input."

The skill tells Claude to ask for the agenda, any pre-read materials, and board slides or a management presentation. From these Claude is to extract agenda items, proposed resolutions, exhibits and expected votes. Where no materials exist, the skill has it insert a placeholder and forbids fabricating discussion content. What directors said on the call has to reach the draft through the attorney's input, and the review checklist asks a person to check attendance and votes.